A new postdoc has inherited a single-cell analysis from a departing colleague. One notebook crashes during setup, another runs out of graphics memory, and she wants a single place to look up each failure instead of searching model by model.

The scvi-tools skill in Anthropic's bio-research plugin, kept in the GitHub repository anthropics/knowledge-work-plugins, includes such a reference at `references/troubleshooting.md`. It is a consolidated guide for diagnosing and resolving common issues across all scvi-tools models.

The guide opens with a quick-diagnosis table that pairs a symptom with its likely cause and a quick fix. Longer entries follow, grouped under headings such as data format issues, GPU and memory issues, training issues and integration issues. These entries name the cause and give a solution, mostly as code. She can match her error to the table first and then read the fuller entry.